**The wait tool belongs on the thread's create request**

The wait tool, part of async tools on the Claude API, must be declared on the create request when a conversation uses a message thread (beta; a short-lived conversation stored on the server). The create request is the one carrying `"thread": {"type": "create"}`. A continue request can't send `tools`, so the declaration can't be added there.

```python
reply = client.beta.messages.create(
    model="claude-opus-5-6", max_tokens=16000,
    tools=tools,  # includes the wait tool
    messages=messages,
    thread={"type": "create"},
    betas=["message-threads-2026-08-12"],
)
```

This Python SDK example assumes `client` is `anthropic.Anthropic()` and that `tools` and `messages` are your own lists.